A marathon training app numbers its weather lookups with its own counter, `call_1`, `call_2` and so on, and the developer intended to label each answer sent to Claude with those numbers.

The Claude Messages API supplies the label itself. When Claude asks for a tool, its `tool_use` block includes an `id`. The caller copies that value into `tool_use_id` on the `tool_result` block, the block that returns the tool's output, and the match ties the answer to the call:

```json
{"type": "tool_use", "id": "toolu_abc123", "name": "get_weather", "input": {"location": "Paris"}}
```

```json
{"type": "tool_result", "tool_use_id": "toolu_abc123", "content": "72°F and sunny"}
```

The field names differ, `id` on the call and `tool_use_id` on the result, while the value is identical. His code should read it from Claude's response and drop the counter from the request.